**Our Claude workload is a weekly batch job and nothing runs in between. Will encryption key webhooks still cover us?**

Not dependably. Anthropic sees a refusal from your key management service (KMS) only when a request uses the customer-managed encryption key. While nothing uses it, `external_key.failed` from organization webhooks (beta, Claude API) might not come.

Recovery has a similar gap. If no request uses the key within about a day of the last refusal, Anthropic stops waiting for a success, and `external_key.recovered` might never be sent.

After any fix, confirm it yourself instead of waiting. Call `POST /v1/organizations/external_keys/{external_key_id}/validate` again, then send a Messages API request in each workspace that uses the key.